Diego's notes for an infrastructure project record the ID of a long Claude Code conversation. Whenever he picks it up to run unattended, it turns up under a different ID with no explanation, and he edits his notes again.

He wants to resume the conversation as a background session, one that runs without a terminal attached:

```bash
claude --resume <session-id> --bg
```

Before Claude Code v2.1.257, combining `--resume` with `--bg` always started a copy under a new ID and said nothing. Version 2.1.257 made this command either continue the session under its own ID or start a copy under a new ID and print a `note:` line explaining why. Diego needs to pass the session ID, because `--continue`, a bare `--resume`, and `--resume` with a name or path start a copy with the same note. The session appears in agent view (`claude agents`, research preview).